So that developers could try coding with Claude while on the go, Anthropic added mobile access on October 20, 2025. The company described the experience as an early preview and expressed the hope of refining it quickly using user feedback. This access took the form of Claude Code in Anthropic's iOS app, released within the research preview of Claude Code on the web.